**Q: After the `build-mcp-server` skill finishes its questions, what kinds of server can it end up recommending?**

It recommends one of four deployment paths, based on your answers in its discovery phase, and scaffolds the Model Context Protocol (MCP) server to match:

1. **Remote Streamable HTTP**, the default for anything that wraps a cloud API.
2. **MCP apps**, which extend a server with interactive widgets rendered in chat.
3. **MCP Bundles (MCPB)**, which package a local server and its runtime as one `.mcpb` archive.
4. **Local stdio**, which remains available for prototyping.

The skill is the entry point of the `mcp-server-dev` plugin.